**When your stored connection ID might not be the only one**

A customer may have made another connection to your app since you saved their IDs. Revoking the stored `connection_id` ends only that one connection. To end all of your app's connections on the profile from your back end, send `user_profile_id` in its place to `https://auth.claude.com/v1/oauth/revoke`, with your app's client authentication:

```json
{
  "user_profile_id": "uprof_01HV9Z",
  "client_id": "clid_01ABcDeFgHiJkLmNoPqRsTuV",
  "client_assertion_type": "urn:ietf:params:oauth:client-assertion-type:jwt-bearer",
  "client_assertion": "YOUR_CLIENT_ASSERTION_JWT"
}
```

For ending one connection whose ID you hold, `connection_id` is the field to use. This applies to Linked billing in the Claude Platform OAuth beta.